Sometimes a mid-cycle plan change leaves more unused value in the old Claude plan than a single cycle of the new plan costs. For Pro, Max, and Ultra plans purchased on the web, that surplus is kept for the subscriber. It goes towards paying later invoices automatically, with no step for the subscriber to take. The stored surplus is called a credit on the account.